Exploring data, automating workflows and making informed decisions, all through conversation with an AI assistant, are the three activities that one Claude marketplace listing promises for event data. The listing belongs to ADITUS Evo, the MCP connector for the ADITUS Evo platform. By its own account, the connector "transforms complex event data into actionable insights", and speed, precision and scalability were its design goals.